**Which credentials does the `ant` CLI use for Amazon Bedrock? Do I give it my Anthropic API key?**

Don't give it an Anthropic key. When the latest version of `ant` targets Bedrock's `bedrock-runtime` endpoint, which happens when you set `ANTHROPIC_BEDROCK_REGION` or pass `--bedrock-region`, it signs the request with credentials from the default AWS credential chain. The exception is when the `AWS_BEARER_TOKEN_BEDROCK` environment variable is set: in that case the CLI doesn't sign with the default chain.

Setting `ANTHROPIC_API_KEY` actually works against you here. That variable takes precedence over the Bedrock region and can send your Claude request somewhere other than Bedrock, so keep it unset. To verify that your AWS credentials work, run `aws sts get-caller-identity`.